**I copied a `context_management` block into my Python request to Claude. Do I need a flag alongside it?**

Yes. Context editing on the Claude API is in beta, and you enable it by sending the beta header `context-management-2025-06-27` with your requests. The beta supports two kinds of clearing: tool result clearing and thinking block clearing. In the Python SDK, call the beta messages method and pass the header value in `betas`. This request turns on tool result clearing with default options:

```python
response = client.beta.messages.create(
    model="claude-opus-5-6",
    max_tokens=4096,
    messages=[{"role": "user", "content": "Look up this week's robotics news"}],
    tools=[{"type": "web_search_20250305", "name": "web_search"}],
    betas=["context-management-2025-06-27"],
    context_management={"edits": [{"type": "clear_tool_uses_20250919"}]},
)
```